Leaving out a required lifecycle rule, or adding a further rule that expires objects, causes **Test setup** in the Claude Console to fail for an Amazon S3 bucket made with your own tooling. For customer-owned storage in Enterprise Frontier Safeguards, which is in beta, add no lifecycle rule beyond the supplied ones. The lifecycle rules, the bucket policy, and the S3 Inventory configurations should all be copied from one place, the CloudFormation template in the **Connect storage** dialog.